Sofia sells a commercial Model Context Protocol (MCP) server, distributed as a package in a third-party package registry. She wants it listed in the central MCP catalog but fears that listing it would give her code away.

The License clause of the Official MCP Registry Terms of Service separates the listing from the package. Metadata that she submits to the official MCP Registry (currently in preview), such as the schema name and description, URLs and identifiers, is intended to be public. Together with other Registry Data, meaning data about servers and their developers, it is dedicated to the public domain under CC0 1.0 Universal.

The dedication applies only to Registry Data. It does not extend to packages in third-party registries that a listing points to, so Sofia's package itself is outside it.